When a remote participant in a Zoom Video SDK session switches their camera on, the app needs to show that video, and when the camera goes off the app needs to remove it. The Zoom plugin's Video SDK skill, `build-zoom-video-sdk-app`, handles both cases in one listener that reads `action` and `userId` from the payload.

```javascript
client.on('peer-video-state-change', async (payload) => {
  const { action, userId } = payload;
  if (action === 'Start') {
    const el = await stream.attachVideo(userId, VideoQuality.Video_360P);
    container.appendChild(el);
  } else {
    await stream.detachVideo(userId);
  }
});
```

The check `action === 'Start'` leads to `attachVideo()` and an append to the DOM, and every other value leads to `detachVideo()`. The event carrying this information is `peer-video-state-change`.